A prefixed wrapper resolves a name collision between two MCP servers wrapped as custom tools in Claude Managed Agents (beta). The developer defines the wrapper by hand, gives it a prefixed name, and has it call the tool on the server under its original name. It is needed because a custom tool's `name` must be unique within the agent. The prefix cannot be `mcp__` or `ant__`, which are reserved.